`root-cause-capa`, the defect-investigation skill in the Claude for Manufacturing plugin, checks whether failures cluster by lot, shift, operator, machine or tool change, and it attaches two warnings to that check. Clustering on small numbers is not a pattern; its example is three failures split two-to-one, and Claude is told to say so plainly. When failures cluster by operator, Claude is to "name the pattern, not the person," because an investigation that terminates on an individual has usually stopped one question early.